**The `Select` element's props**

`Select` is the dropdown that a Claude Code mod can draw in the terminal, the Desktop app, and VS Code. It takes an `onSelect(value)` callback and lists its choices in `options`. That list needs at least one choice, and no two choices may share a value. Like every `Select`, this JavaScript example also carries a `key`:

```javascript
Select({
  key: 'size',
  options: [{ value: 'sm', label: 'Small' }, { value: 'lg', label: 'Large' }],
  onSelect: (value) => { /* ... */ },
})
```